**`CLAUDE_CODE_PROMPT_CACHE_TTL`**

`CLAUDE_CODE_PROMPT_CACHE_TTL` selects the prompt cache TTL (time to live) for the main conversation in Claude Code. That covers interactive turns, `-p` turns, SDK turns, and the helpers that run inline with them. Claude Code accepts exactly two values, `5m` and `1h`. Choosing `1h` affects cost, because the API bills 1-hour cache writes at a higher rate. `FORCE_PROMPT_CACHING_5M` overrides this variable. Claude Code v2.1.242 or later is required.

```bash
export CLAUDE_CODE_PROMPT_CACHE_TTL="1h"
claude
```